Deployable code for running the Claude Agent SDK on Kubernetes, Modal or local Docker is available in Anthropic's hosting cookbook, which lives in the `anthropics/claude-cookbooks` repository on GitHub under `claude_agent_sdk/hosting`. That code deals with where the container runs. A second decision concerns the container's lifetime compared with the sessions it serves, and the answer to it determines which session pattern you pick.